**What a deployment budget bounds**

A deployment budget in Claude Managed Agents (beta) is a spend cap that gets copied onto every session the deployment starts. Each run is therefore limited separately, and the deployment's cumulative spend is not what the cap measures. A budget with `amount` `"2000"` (in cents, so $20) gives every run its own $20 ceiling. When you change the deployment's budget, the new value reaches only sessions started after the change; sessions that are already running are unaffected by it.